**`.claude/rules/` in Claude Code**

Files in `.claude/rules/` store instructions that load every session or when matching files are opened. They can be scoped to file paths and are best for language-specific or directory-specific guidelines. A rule with `paths` frontmatter loads only when Claude works with matching files, which saves context and keeps CLAUDE.md focused. By comparison, CLAUDE.md covers the whole project and loads every session, while skills are task-specific and load when invoked or relevant.